Which GitHub Actions runs should be trusted to deploy a pharmacy stock-forecast assistant? Its developer wants only runs started by a push to main, and first thinks of comparing the token's subject string.

An `anthropic_federation_rule` in the Anthropic Terraform provider (Claude API) can match claims instead, which suits GitHub Actions because it writes the subject in more than one format:

```hcl
resource "anthropic_federation_rule" "deploy" {
  name      = "forecast-deploy"
  issuer_id = anthropic_federation_issuer.github.id
  match = {
    claims = {
      repository_id       = var.github_repository_id
      repository_owner_id = var.github_repository_owner_id
      ref                 = "refs/heads/main"
      event_name          = "push"
    }
  }
  oauth_scope = "workspace:developer"
  target = {
    service_account = { service_account_id = anthropic_service_account.ci.id }
  }
  workspace_id = anthropic_workspace.forecast.id
}
```

The issuer, service account, and workspace are declared elsewhere in the configuration. A matching run trades its OIDC token for a short-lived access token that acts as the service account in that workspace. The `workspace:developer` scope doesn't extend to organization resources.